Priyanka, a release engineer, opened an old conversation on a Linux build host because its title looked relevant. Later, a recurring prompt that she had never written ran without asking her.

She had used `/resume` in Claude Desktop on Amazon Bedrock, which continues a Claude Code session saved on an SSH host. The Claude Code engine takes a resumed conversation as its own earlier turns. Like `claude --resume`, it also acts on what the session file records without asking the user. Scheduled prompts are one example: the engine sets them up again, and they run when they are due.

Claude Desktop doesn't vouch for the contents of a session file. The list lets a user select a conversation by its title alone, even one that they have never seen, which is what Priyanka did.